# Planning notes: mapping a contract-summary tool onto SDK calls

A team building a Java command-line tool wrote down three requirements and matched each to a part of the Anthropic Java SDK before writing code.

**Requirement 1: send a PDF from the user's disk to the Claude API.** The path is opened as a stream and labeled `application/pdf` inside a `MultipartField`, the SDK's wrapper for file content:

```java
FileUploadParams params = FileUploadParams.builder()
    .file(
        MultipartField.<InputStream>builder()
            .value(Files.newInputStream(Paths.get("/path/to/file.pdf")))
            .contentType("application/pdf")
            .build()
    )
    .build();

FileMetadata fileMetadata = client.files().upload(params);
```

**Requirement 2: use batch processing for the summaries.** Support for message batches lives under the `client.messages().batches()` namespace, so the batch module starts from that call.

**Requirement 3: fetch a file by its ID and store it locally.** The `download` method on `client.files()` takes an ID string or a params object; the ID form suits a command-line argument. It returns a binary `HttpResponse` (package `com.anthropic.core.http`), the SDK's type for responses that aren't necessarily parsed as JSON. The team chose `Files.copy` inside try-with-resources:

```java
try (HttpResponse response = client.files().download("file_abc123")) {
    Files.copy(
        response.body(),
        Paths.get(path),
        StandardCopyOption.REPLACE_EXISTING
    );
} catch (Exception e) {
    throw new RuntimeException(e);
}
```

`REPLACE_EXISTING` means that a second run overwrites the earlier copy at `path`, a behavior the team added to the tool's help text.